While updating an onboarding guide, Noor, an engineering manager, finds that three authors described the same thing in conflicting ways. One wrote that a task sent off with `--cloud` becomes a "web session". Another called it "Claude Code on the web". A third used that same phrase for the browser page where people work.

The current Claude Code term for the session itself is cloud session. It replaces both "web session" and the old habit of using "Claude Code on the web" for any session that runs in the cloud. The phrase "Claude Code on the web" survives with a narrower meaning: it names only the browser surface at claude.ai/code, a surface being any place where Claude Code is accessed.

Noor writes "cloud session" for the work that `--cloud` sends off and reserves "Claude Code on the web" for claude.ai/code.